Spara calls itself "the platform for agent-led growth" in its Claude Marketplace plugin listing. The audience it names is GTM (go-to-market) teams, at companies that range from high-growth startups to the Fortune 500. By Spara's own account, these teams win more revenue by putting AI agents to work across the full sales cycle, while their sales reps stay focused on the deals that need them.